**How Claude Ship is billed**

Claude Ship bills each of its GitHub pull request agents, Code Review, PR Steward, and Claude Approvals, on token usage. The charges go through the organization's usage credits. They are kept separate from the usage that a Team or Enterprise plan includes, so work done by these agents draws on usage credits and not on the plan's included usage.